`custom_id` is the label a developer puts on each request in a batch for the Claude API's Message Batches API, for example `"request-1"` or `"request-2"`. After asynchronous processing, the same label returns on that request's result. In the Anthropic Python SDK it is read as `result.custom_id`, which connects an outcome to the request behind it.

```python
for result in client.messages.batches.results(message_batch.id):
    print(f"[{result.custom_id}] {result.result.type}")
```